Two chores keep slowing down work on a bedtime-story generator: backing out an edit that lowered the score, and reconstructing how the system prompt read several experiments ago. A single running copy of the prompt helps with neither.

Eval hill-climbing, which changes a Claude-powered app and re-runs a fixed eval each round, leaves two records in the round's folder, `vN/`. The first is the diff, saved as `vN/change.patch`, which lets the change be reverted cleanly. The second is a full snapshot of the artifact after the change, whether a system prompt, a skill file such as `vN/skill.md`, or whatever else is being iterated on. The snapshot makes the round inspectable on its own, with no replaying of earlier patches. The developer reverts with the patch and reads old wording from the snapshot.